**Troubleshooting: a scheduled task ran in the cloud, but the Claude Compliance API shows no session**

*Applies to:* Claude Enterprise organizations that use the Compliance API's remote session list, the endpoint that lists sessions running in the cloud. A session is one conversation with Claude.

*Symptom:* A user reports that a scheduled task has been running, yet the expected sessions are absent from the list.

*Check 1: Is it a Claude Code task?* Most runs of Claude Code cloud scheduled tasks are not returned by the remote session list, so their absence is expected. Ask how the user set the task up. Adding a repository, a GitHub event trigger, or an API trigger in the scheduled task form are examples of how a Claude Code cloud scheduled task gets created. If a few Claude Code task runs do show up while others are missing, look at project membership: a run that belongs to a project in the new projects experience can be returned.

*Check 2: Did the user delete the task?* Deleting a scheduled task removes the sessions that its runs started. Those sessions are gone from the list, and the Compliance API offers no way to recover them.

*Where not to look:* The Compliance API's Activity Feed will not confirm the second cause. It has no record of the session deletions that follow from a task deletion. Ask the user directly, and check whether an earlier export of your own already holds the transcripts.